While wiring up a hotel front-desk assistant in Python, Kenji noticed a field for an identifier in the reply that carries his function's output. He filled it with a label of his own, the function's name, because it seemed descriptive.

That field is `tool_use_id`, and in the Claude API it isn't free-form. When Claude asks for a function call, it sends a tool use block that has its own `id`. The tool result block that answers it must carry that same value in `tool_use_id`. Kenji should copy it from the response instead of inventing one:

```python
tool_use = next(b for b in response.content if b.type == "tool_use")

result_block = {
    "type": "tool_result",
    "tool_use_id": tool_use.id,
    "content": "15:04:22",
    "is_error": False
}
```

The matching value is how Claude knows which of its requests this output answers.